**One sublease, two readers: comparing Claude summaries for an attorney and a tenant (Python)**

Suppose an application uses Claude to summarize the same sublease for an attorney and for a prospective tenant with no legal training. Some design choices are shared, and one depends on the reader.

**Shared: what to extract.** Both versions can start from a Python list whose strings each name a category followed by its sub-items in parentheses. Two entries from such a list look like this:

```python
details_to_extract = [
    "Parties involved (sublessor, sublessee, and original lessor)",
    "Term and rent (start date, end date, monthly rent, and security deposit)",
]
```

**Shared: a fixed layout.** Claude can produce structured summaries in a predetermined format. A standard format improves readability and comprehension, particularly when the original is written in complex legal language or technical jargon. It also lets the attorney pick out key points quickly and compare this sublease with others.

**Different: vocabulary.** Both texts should be clear and easy to understand. The tenant is not a legal expert, so that version should leave out legal jargon that could cause confusion. Readability is judged with the audience in mind.

**Of particular use to the attorney: citations.** The prompt can tell Claude to include accurate citations for every legal point it references, so that a legal professional can more easily review and verify the content. Proper attribution is crucial in legal summaries, where it supports credibility and compliance with legal standards.